A small-town council member is preparing remarks on a minimum wage proposal. He asks Claude one question, gets a confident summary, and is about to paste it into his notes.

Two of Anthropic's tips for political conversations with AI such as Claude fit this moment. One is to ask the AI to gather evidence and then examine the links personally. He should request evidence behind the summary, open each link, and read whether it supports what was said.

The other is to ask the same question from different angles. Having asked how the proposal would help workers, he can ask how it would affect employers, and then what its critics and supporters each argue. Comparing those answers helps him see all sides of the issue before he speaks at the meeting.